Agent Skills on Microsoft Foundry are stable, with two restrictions. Skills, the packages of instructions and resources that extend Claude, work there only on Hosted on Anthropic deployments. In addition, Foundry does not support the skill version download endpoint, which has this method and path:

```
GET /v1/skills/{skill_id}/versions/{version}/content
```